**Shutting out one host without listing all the others**

Some agents should browse broadly and avoid just a handful of hosts, such as an ad server. Others should touch nothing beyond a short approved set. Claude Managed Agents (beta header `managed-agents-2026-04-01`) serves the first need with a denylist called `blocked_domains` and the second with an allowlist called `allowed_domains`. You pick one of them for each `web_search` or `web_fetch` entry in the toolset's `configs`, and you can put up to 64 domains in it.

```python
{"name": "web_fetch", "blocked_domains": ["ads.example.com"]}
```